**My understanding is that with the Glovo plugin I can check out and pay without leaving my Claude conversation. Is that how it works?**

No, the purchase is finished on Glovo's side. Glovo's listing in the Claude marketplace says that once you're ready to order, Claude takes you directly to the Glovo app or the Glovo website, and you complete the purchase there. The part that happens in Claude comes earlier: you describe what you need in your own words, refine the results by things like budget or brand, and look at live availability, prices and store details. After you have chosen, say, a skincare product or a bouquet of flowers, Claude hands you over to Glovo to place the order.